**How every tier's social studies worksheet ends**

One open-ended or reflective question closes each student worksheet, with no tier excused. Examples are "What questions does this source raise for you?" and "How does this connect to something happening today?" Printing a task that the teacher plan never mentions counts as a failure, so the plan names this prompt in the **Worksheet tasks** line for every tier. Under the social studies reference of Anthropic's `k12-lesson-differentiation` skill, the prompt is kept in `shared.reflect_prompt`.